Anthropic's "Preparing your security program for AI-accelerated offense" offers a practical starting point for AI vulnerability scanning of existing code. A team picks one internet-facing service that has few current owners and scans its input handling and auth logic. The agent runs in isolation, and a verification step is added so that the team acts on confirmed findings. Anthropic considers one service done properly a reasonable basis for estimating what a broader program will cost.